**Q: My Go agent is on SDK 1.13.0, which I picked because it has context management. Shouldn't I be able to clear thinking with it? I can't find the option.**

Not in that version. The Anthropic Go SDK (anthropic-sdk-go) added context management features in version 1.13.0 on 2025-09-29, but the ability to clear thinking in context management came a month later, in version 1.16.0 on 2025-10-29.

Upgrading to 1.16.0 also takes you past version 1.15.0, released on 2025-10-28, which added support for agent skills. In order, the releases were 1.13.0 for context management, 1.15.0 for agent skills and 1.16.0 for clearing thinking.